**Q: We've been using seat tiers to decide who gets which tools in Claude Enterprise. Once everyone is on the same seat, how do I keep some people out of Claude Code or Cowork?**

Use role-based access controls (RBAC). When Standard and Premium seats are replaced by the single usage-based Claude Enterprise seat, seat tiers stop controlling which tools a user can reach, and admins manage that access through RBAC instead. Timing matters here. If your organization needs to restrict specific users from tools like Claude Code or Cowork, Anthropic recommends configuring your RBAC policies before the migration takes place.